**Q: My understanding is that once Claude is connected to Close CRM, what it can read depends on my own Close permissions. Is that correct?**

Yes. The Close MCP server, which connects Close to Claude through the Model Context Protocol (MCP), lets Claude read data based on your Close permissions. The Claude marketplace listing for Close gives four examples of readable data: leads, contacts, opportunities and activities. These are offered as examples, so the list is not presented as exhaustive. Reading is separate from writing: whether Claude may also write to Close is an optional choice that you make during setup.